A newsroom's fact-checking agent uses Claude with web search. When a long search run stops partway, the agent appends the partial reply to the conversation and sends it again. That worked until the team enabled the beta that lets one turn span several requests. Now some follow-up requests fail with a 400 error.

The beta is Resumable Messages on the Claude Messages API, and it changes how a paused turn continues. A response has `stop_reason` `pause_turn` when the server-side loop running server tools reaches its iteration limit, which defaults to 10. Ordinarily, sending the assistant content back is the way to continue. If the request enables Resumable Messages, the `pause_turn` response is continued with its resumption token. A continuation request that enables Resumable Messages and has no token can return a 400 error, so the agent has to continue the turn using the token from the paused response.